A fourth-grade teacher wants to hand three leveled math sheets straight to her students, and she worries that notes meant for her eyes, such as what to watch for in a struggling child's work, will end up printed on them.

Anthropic's `k12-lesson-differentiation` skill, published in the GitHub repository anthropics/k12-teacher-skills, addresses this in its math reference file. The file defines three student worksheet documents with the ids `worksheet_group_a`, `worksheet_group_b` and `worksheet_group_c`, for the Below, At and Above tiers. It tells Claude to put no teacher notes, look-fors or rationale in any of them.

The reason lies in the skill's output rule: one teacher-facing plan plus three purely student-ready worksheets. Per-level documents that mix teacher notes with student problems are named as a specific failure mode. Material for the teacher belongs in the separate `teacher_plan` document.